`open_telemetry=False` is a constructor argument of the `anthropic` Python SDK client that turns OpenTelemetry spans off for that one client. The SDK emits spans into the global tracer provider without needing tracing arguments, so this argument is the way to exclude a single client from it. The settings a client ends up with are visible in `client.open_telemetry`. OpenTelemetry tracing in the SDK is in beta.

```python
import anthropic

client = anthropic.Anthropic(open_telemetry=False)
```